# First Claude Cowork Use Cases Compared by Function

Anthropic's guide "Deploying Claude across your organization" proposes one starting task for each of six business functions. Each is a Level 1 entry point, meaning a single, real deliverable that Claude produces against the team's actual files and systems. The guide chose these tasks because they convert quickly into Level 2 skills once a team has run them a few times by hand.

| Function | First use case | What to measure |
|---|---|---|
| Legal | NDA review and redline against the team's playbook | Review turnaround time; queue depth |
| Finance | Variance analysis with root-cause commentary | Time from close to narrative; analyst hours per cycle |
| Sales | Pre-call research and brief generation | Prep time per call; rep-reported confidence |
| Product | PRD drafting from customer feedback and analytics | Time to first reviewable draft |
| HR | Performance review drafting from rubric and manager notes | Cycle completion rate; manager time per review |
| Marketing | Campaign brief to asset draft against brand guidelines | Concept-to-review time; rounds of revision |

Every row includes at least one measure of time. Product is the only function with a single measure. Legal adds queue depth, HR adds cycle completion rate, and Marketing adds rounds of revision. Sales pairs prep time with the confidence that reps themselves report.

The measures fit the guide's general rule for evaluating a Claude Cowork pilot, which is to define success among the relevant stakeholders before the pilot starts. In the guide's words, "Hours saved per week" is measurable and "Transformation" is not.